A real-estate listing writer in Ruby refers to several SDK constants, and its developer wants a checklist of which ones survive the move to Ruby SDK v2 (Claude API version `2026-10-21`).

The `Role` enum modules survive untouched. Three constants nested under the message classes were removed, since `MessageParam` and `BetaMessageParam` are now unions with one class for each role. The right replacement for content depends on whether the message is a system message:

| Removed | Replacement | For a system message |
| --- | --- | --- |
| `MessageParam::Content` | `MessageContentParam` | `SystemMessageParam::Content` |
| `BetaMessageParam::Content` | `BetaMessageContentParam` | `BetaSystemMessageParam::Content` |

The third is `BetaMessageParam::ClearAt`, which becomes `BetaSystemMessageParam::ClearAt`.

To write the full path, put names that begin with `Beta` under `Anthropic::Beta` and the rest under `Anthropic`. That gives, for example, `Anthropic::MessageContentParam` and `Anthropic::Beta::BetaMessageContentParam`.